Why would anyone demand that a cheaper Claude configuration beat the old setup's average eval score, when merely matching it is the goal? The answer lies in single runs: if a candidate is run once and lands on that average or slightly beneath it, the candidate is just as likely to be worse than the old setup as equal to it. A read like that cannot show parity. One measured migration handled this by placing its pre-registered quality floor higher than the baseline mean.